**`ToolError` in the MCP Python SDK**

`ToolError` is the exception that a tool in the MCP Python SDK raises to mark its result as failed. Tools that change data should use it for failures, because error text returned as a plain string comes back as a successful result. In version 2 of the SDK, it is imported and raised as shown here, in this case inside a `book_room` tool that was given an unknown `room_id`:

```python
from mcp.server.mcpserver.exceptions import ToolError

raise ToolError(
    f"No room has the ID {room_id}. "
    "Call find_available_rooms to look up the room's ID."
)
```